Some breweries on an inventory platform may only read stock levels, while others may also place orders. The platform's token endpoint currently copies whatever permissions an agent asks for straight into the access token.

That shortcut skips a required check for workload authorization grants, the signed JWTs that Claude Managed Agents uses to get an agent a token for an MCP server (beta, by request). Scopes are handled in two places. During onboarding, the operator of the authorization server tells each customer which scopes to request. On each token request, the server verifies that the caller is allowed the scopes named in the `scope` parameter.

The parameter might not be present at all. In that case the server checks that the caller is allowed its default scope, and only then issues the token.